PreToolUse hooks are how Claude Code enforces hard rules. Because they run before a tool call and can block it, they turn a team's requirements into guarantees instead of suggestions. Typical rules include blocking writes to a production config directory, blocking bash commands that contain `rm -rf`, and blocking commits to main. The hook blocks an action by exiting with code 2.